**Checking whether a marketplace's last sync worked**

To learn if a repository-backed plugin marketplace in a Claude Enterprise organization synchronized successfully, is still running, or failed, call `GET /v1/organizations/plugin_marketplaces` in the Claude API and read one field. It shows `success` or `in_progress`, or one of four failures: `failed_auth`, `failed_content`, `failed_limits` and `failed_transient`. A null means no attempt has been made yet, which is permanently the case for upload-based `manual` marketplaces. The field is `sync_status`.